Official data and academic papers count as primary sources, and reputable journalism counts as a secondary source, when the claude-agent-sdk-demos research agent checks a claim. Claude is instructed to seek both kinds for every factual component and also to look for counter-evidence, meaning material that goes against the component. These three tasks make up the "Source Search" step of the `/fact-check` slash command.